Each week the same archives land in the review folder at a real-estate platform, and the two engineers who read Claude plugin code open them again just in case. They also miss newer versions that members have not received yet.

The Plugins API for Claude Enterprise organizations fixes both problems. For each flagged plugin, download the archive of the served version, the one members receive:

```
GET /v1/organizations/plugins/{plugin_id}/versions/{served_version_id}/content
```

Download any unserved version that meets one of your flagging tests as well, putting that version's ID in place of `{served_version_id}`.

A version's files never change. Keep a list of the version IDs already reviewed, along with each one's `content_scan` (the scan result) at the time, and skip a reviewed version unless its `content_scan` has changed since then. The request needs an Enterprise Admin API key, and `read:plugins` is accepted.